An organization that wants plugins fitted to its own tools and workflows can find a Claude marketplace plugin made for that job. It handles creating such plugins, customizing them and managing them. The name of this plugin is Plugin Management, and its marketplace page sits at claude.com/marketplace/plugins/cowork-plugin-management.